**Which permission mode a new local Code tab session starts in**

A fresh local session in Claude Desktop's Code tab can open in a permission mode you didn't expect, so verify it ahead of your first prompt. Claude Code remembers, per folder, the mode you picked in a local session, and that pick wins over a default in the project's `.claude/` settings; a pick of Plan lasts for one session only. Defaults in managed settings or `~/.claude/settings.json` may nonetheless apply to a new local session. The key that holds such a default in a settings file is `permissions.defaultMode`.